**Only 20 rows come back from the Claude Code Analytics API. Can I get more per request?**

Yes. Twenty records per page is what the Claude Code Analytics API returns when you leave out `limit`. This optional integer parameter controls page size and accepts values up to 1000.

```bash
curl "https://api.anthropic.com/v1/organizations/usage_report/claude_code?\
starting_at=2025-09-08&\
limit=1000" \
  -H "anthropic-version: 2026-10-21" \
  -H "x-api-key: $ANTHROPIC_ADMIN_KEY"
```

If the day holds more records than fit on one page, use the other optional parameter, `page`. It takes a string, and that string isn't a page number such as 2 or 3. It is an opaque cursor token, meaning a value you pass along without interpreting it, copied from the `next_page` field of the response you just received.